Project histories, task statuses and organizational knowledge are the kinds of context that Anthropic says Claude gains about a person's work after that person connects their tools. Anthropic adds that the connection lets Claude "take actions across every surface." The company made both claims on May 1, 2025, when it announced the feature that provides these connections, called Integrations.